Two arguments are one too few for canceling a batch in the Claude Go SDK. In the Message Batches API, which handles Messages API requests asynchronously, each Go service method expects a params struct following the batch ID, whether or not there is anything to put in it. For `client.Messages.Batches.Cancel`, that struct is `anthropic.MessageBatchCancelParams`.

```go
// Incomplete: client.Messages.Batches.Cancel(ctx, batch.ID)

// Complete:
canceled, err := client.Messages.Batches.Cancel(ctx, batch.ID, anthropic.MessageBatchCancelParams{})
```